`engagementId` is the key by which state should be persisted in a Zoom Contact Center web integration, under a hard guardrail of the contact-center/web skill in the partner-built Zoom plugin (Anthropic's knowledge-work-plugins repository). The wording is "Persist state by `engagementId`." The next guardrail in the skill's list adds a warning: "Expect context switching and background app behavior."